**Where do I get a bearer token for Claude in Amazon Bedrock?**

*Is the console the only place to create one? I'd like my code to generate tokens if possible.*

The Amazon Bedrock console can generate both kinds of bearer token, short-term and long-term. AWS refers to them as Amazon Bedrock API keys, and they let you call Claude on the `bedrock-mantle` endpoint without signing requests.

For short-term tokens there is a second route: AWS's token generator libraries, which suit your goal of generating tokens from code. Remember that a short-term token works only in the AWS region where it was generated and lasts up to 12 hours, or less if the generating AWS session ends first. Instructions are on the API keys page of the Amazon Bedrock User Guide.